**The modules of the pull request review crew**

The pr-review-crew quickstart in anthropics/claude-quickstarts divides a code review among Claude agents: a bug hunting agent, a verifier, a skeptic, a patcher and a reviewer. Its Python files fall into three groups.

The first group defines the run. `pipeline.py` contains the crew's steps, their setups and the command line, and it's the file you call from your repository's root:

```bash
python /path/to/pipeline.py --repo . --base origin/main --head HEAD
```

`repo.py` deals with the pull request itself, meaning its copies, its diff and its settings, and it also covers what each agent reads. `solo.py` is the one-session setup.

The second group confines and tests the work. `sandbox.py` supplies the jail for every command, the hook on every tool call and the limits on each step. `checks.py` holds what the crew's own code runs, which is each proof, each fix and all the fixes together. A proof here is a failing test that demonstrates a bug.

The third group produces the result. `triage.py` is responsible for the risk tier and for how many people approve. Three more files share the output: `report.py`, `land.py` and `earlier.py` cover the comment and `report.json`, how fixes go out, and what a later push carries over. The comment gives a risk rating and a fix for each proven bug, and `report.json` lists every finding with why it stood or not.